**A build that fails over one unfamiliar setting**

The karaoke app's lyric-trivia feature calls `claude-opus-5-6`, and its developer wants to send a setting that the Anthropic TypeScript SDK's types don't list. The build stops at that line, so she considers building the request by hand.

Only the compiler objects. At runtime the SDK doesn't validate that a request matches its type, so a `// @ts-expect-error` comment above the undocumented parameter lets it through (`baz` is a placeholder):

```typescript
client.messages.create({
  max_tokens: 1024,
  messages: [{ role: "user", content: "Ask me a lyric question." }],
  model: "claude-opus-5-6",
  // @ts-expect-error baz is not yet public
  baz: "undocumented option"
});
```

Extra parameters usually travel in the body of a `POST` request or the query of a `GET` request. The technique has limits: on `DELETE` requests, and on calls without query or body parameters of their own, such as `client.messages.batches.retrieve()`, the SDK drops them silently. Those calls need the `query` or `body` request option instead.